At 2 a.m. the on-call engineer for a game studio's narrative-writing platform sees that one of four items on a customer's record has switched off, and the runbook doesn't say what any of them controls.

Those items are the Enterprise Frontier Safeguards (EFS) features, found in `programs.efs.features` when the customer's user profile is retrieved from Claude Platform with `GET /v1/user_profiles/{id}`. Each is `active` or `inactive`, and each lets that customer's traffic use one thing:

| Feature | What the traffic can use |
|---|---|
| `data_retention_exemption` | Models that normally require data retention |
| `cmek` | An encryption key held by the platform or the customer |
| `storage` | A bucket held by the platform or the customer |
| `human_review_exemption` | A workspace with Anthropic Human Review turned off |

With this table in the runbook, an `inactive` beside `storage` points the engineer to the bucket, and one beside `cmek` points to the key.